**Setting `language` for Claude Code dictation**

`language` is the Claude Code setting that selects the voice dictation language, and it also controls the language of Claude's responses. Change it in `/config` or write it directly in settings. The value can be a BCP 47 language code, such as `ja`, or the language name, as in this example:

```json
{
  "language": "japanese"
}
```